**Q: I'm detecting retry exhaustion in Claude Code telemetry by matching `attempt` equal to 11 on `claude_code.api_error` events. Anything lower means it failed for some other reason, correct?**

Not reliably. When a request uses up all its retries on a transient error, `attempt` is at most one more than the effective retry limit. With the default `CLAUDE_CODE_MAX_RETRIES` of 10, that maximum is 11, and it changes if the limit changes.

Treat 11 as an upper bound rather than a signature. Each time Claude Code re-issues the request after a streaming failure, `attempt` restarts from `1`. An event with a lower value can still come from a request whose retries ran out, so a rule that matches only 11 will miss those cases.